Code that sets `strict` on its tools or sends `output_config.format` needs a change before it calls Claude Fable 5.2, Claude Mythos 5.2 or any other Fable or Mythos model from a CMEK organization. Drop both settings from the Claude API request and validate what comes back in code. Those two settings are strict tool use and JSON outputs, which together form structured outputs, and that feature is not available for the Fable and Mythos families when the organization is a CMEK one.